A federated workload sends Messages requests to the Claude API successfully, then gets HTTP 403 from the Files endpoints. That status is the response to a call outside the access token's scope, and it fits a token limited to `workspace:inference`. The other available values are `workspace:developer`, `workspace:manage_tunnels`, `org:admin`, and `flagged_messages:read`. Which one a token carries depends on the Workload Identity Federation rule that minted it, specifically the rule's `oauth_scope`.